Controlling thinking depth changed with the February 5, 2026 launch of Claude Opus 4.6. On new models, the effort parameter became the control for depth, replacing `budget_tokens`. Manual thinking, the mode that combines `type: "enabled"` with `budget_tokens`, was marked deprecated for Opus 4.6. A Claude API request to that model was advised to set the following instead:

```text
thinking: {type: "adaptive"}
```

This recommended configuration is called adaptive thinking.